Priya has inherited a customer-support agent that another team built on Amazon Bedrock. She manages infrastructure as code and wants to see how the agent's tools for remembering things are set up, without changing anything.

The Anthropic Terraform provider (`anthropics/anthropic`, in public beta) has a data source for this. `anthropic_beta_bedrock_agent` reads a Managed Agents agent on Amazon Bedrock, and its one required argument is `agent_id`:

```hcl
data "anthropic_beta_bedrock_agent" "support" {
  agent_id = var.agent_id
}
```

Within the read-only `tools` list, the memory toolset appears under `tools.memory_toolset_20261030`. It has exactly two attributes, both read-only. `configs` is an Attributes List of entries for memory tools, and `default_config` is a single Attributes object with the resolved default configuration. Priya should expect that the provider may still introduce breaking changes, since it is beta pre-release software.